**If none of my Claude Tag domain entries match a request, it just falls back to the environment's network setting, right?**

Only for some hosts. In an Anthropic-hosted environment, when no domain entry or Bundle credential matches, Agent Proxy looks at the host. If an allow entry restricts that host to certain methods or paths, the request is refused. That entry may sit at any precedence level: channel, workspace, Slack defaults or wider. Two kinds of allow entry don't trigger this refusal: an entry for `*`, and one whose sole limit is the port. For every remaining host your assumption holds, and the request succeeds only when the environment's network access setting permits it. This applies to the Claude Tag API beta, available to Claude Enterprise organizations only.